You don't have to be Project Owner to build the Google Cloud Storage bucket that stores Sealed Safety Data for Enterprise Frontier Safeguards (in beta). Install the Google Cloud CLI and Terraform at version 1.9 or newer, and choose a project in which nothing automated removes buckets, grants, or custom roles. Project Owner satisfies the project role requirement, and so does holding every one of these on the project:

- `roles/storage.admin`
- `roles/cloudkms.admin`
- `roles/iam.roleAdmin`
- `roles/serviceusage.serviceUsageAdmin`